Teachers use a report-card comment helper built on the Claude API in tight sittings: thirty requests in a row, then nothing until the next evening. Its developer spreads the week's requests evenly on paper, finds the mean spacing far exceeds the prompt-cache TTL (the entry's lifetime), and crosses caching off his list.

The average hides the bursts. Within a sitting the gaps are short, and each cache read refreshes the entry, so those requests can hit even though the weekly mean looks hopeless. Two methods estimate the hit rate better. With logged timestamps, a TTL walk sorts them and counts a hit whenever the gap to the previous request is <= TTL. With only aggregate volume, the Poisson approximation `1 - e^(-lambda·TTL)` applies, lambda being requests per second. Either one beats comparing the average gap with the TTL, and since this app logs timestamps, the walk is the one to run.